# Start and finish compared: the orchestrate mock for Claude Managed Agents

Claude Managed Agents is Anthropic's hosted runtime for stateful, tool-using agents, which run in sessions that keep files, tool state and conversation across turns. In the anthropics/claude-cookbooks repository, the directory `managed_agents/example_data/orchestrate` supports one of its tutorials. It mocks, in self-contained form, the workflow a maintainer follows to bring an issue to a merged pull request. The cookbook that uses it is `CMA_orchestrate_issue_to_pr.py`, which delivers the directory to the agent as a zip.

Setting what the agent receives beside what a healthy run leaves behind shows the distance it has to cover.

| | What the agent is handed | What a healthy run ends with |
|---|---|---|
| Files to look at | `src/url_utils.py`, `src/blog.py`, `tests/test_urls.py` | `.gh-state/pr_101.json` |
| Tests | Failing tests that catch the bug in `slugify()` | `ci/test: pass` |
| Progress | A buggy `slugify()` | `state: merged` and an `APPROVED` review |

At the start, the sample code is three files: two under `src/` and one under `tests/`. They contain a `slugify()` function with a bug and tests that fail because of it.

At the finish, the evidence sits in a mock state file, `.gh-state/pr_101.json`. A healthy run is defined by three items appearing there together: the pull request's state is `merged`, the continuous integration check reads `ci/test: pass`, and a review is marked `APPROVED`. Passing tests are therefore one of three parts of the healthy ending, alongside the approval and the merge.